A boutique owner hesitates before letting an assistant touch her social accounts. If she spots a typo or changes her mind about a promotion, she wants a chance to pull the post back.

The canva-creator skill, part of Anthropic's small-business plugin, lists "No publishing" among its approval gates. Every social post that Claude stages in HubSpot carries this status:

```
status: SCHEDULED
```

The value `PUBLISHED` is never used, so the owner controls go-live. The posts are still set to go out at their scheduled times, and the final checkpoint says so: "They'll go out as scheduled — you can cancel or edit any post in HubSpot." To fix a typo or drop a promotion, she follows the HubSpot link in that summary and edits or cancels the post there.